FreeSans for body text and FreeSans Bold for headers is the font pairing that accompanies a warm autumnal color palette in Anthropic's anthropics/skills repository on GitHub. That pairing appears under the typography heading of the file `skills/theme-factory/themes/golden-hour.md`, which defines the Golden Hour theme of the theme-factory skill.